The standard authorization model of the Model Context Protocol (MCP) is user-driven: each user independently authorizes an MCP client to access each MCP server. For consumer applications this is ideal, because individuals keep control over what accesses their data. In enterprise environments the same model creates friction and security gaps, which MCP's Enterprise-Managed Authorization extension was designed to address.